An event served without any optional field has more than one possible log entry, one under `0x01` and one under `0x02`, and only one of them needs to match. For every new event on the Activity Feed, a verifier of the beta Access Transparency log rebuilds and hashes the candidate leaves, then follows the audit path from each hash at the event's index toward the checkpoint's root hash. Failing to reach the root with any candidate means the served event is not what the log committed. The audit path comes from the event's inclusion proof.